The owner of a small landscaping firm already pays for Claude and spends most office hours in spreadsheets, quotes, and email. Before asking his bookkeeper to change how she works, he wants to know two things: whether his plan covers having Claude inside those programs, and whether it is released or still on the way.

Claude for Microsoft 365 is Anthropic's product that places Claude inside Microsoft's apps, and it has four parts: Claude for Excel, Claude for PowerPoint, Claude for Word, and Claude for Outlook. All four are generally available on all paid Claude plans. The condition is that the plan is paid, and no particular paid tier is singled out. Since the owner is on a paid plan, it covers each of the four, and signing in with a Claude account is one of the ways to connect.